**Q: Which cases does /claim-chart cite for inducement and for joint infringement?**

For induced infringement under §271(b), the `/claim-chart` skill in Anthropic's claude-for-legal repository cites two decisions: *Commil USA, LLC v. Cisco Systems, Inc.*, 575 U.S. 632 (2015), and *Global-Tech Appliances, Inc. v. SEB S.A.*, 563 U.S. 754 (2011). For divided or joint infringement under §271(a), it points to the directs/controls test of *Akamai Techs., Inc. v. Limelight Networks, Inc.*, 797 F.3d 1020 (Fed. Cir. 2015) (en banc). These authorities appear in Step 5 of the skill's patent workflow, which runs only for infringement charts and tells Claude to flag these theories rather than opine on them.